"Based on your customer service guidelines, I can help you craft a response." Before a Claude 4 or later model can say that about a user's ticket, two round trips with the application have taken place. In the first, Claude ran `view` on `/memories` and got a listing back. In the second, it ran `view` on a relevant file, `/memories/customer_service_guidelines.xml`, and received the text. Request, list, read, respond is the typical order for the Claude API memory tool.